Which Anthropic organization should generate the sign-up links? A developer at a print-shop order assistant has to choose before business customers can apply to Anthropic for zero data retention (ZDR). The company has one organization serving customers and another that engineers use for experiments.

On Claude Platform, user profiles (one per end customer) and enrollment links (which end customers apply from) come from an organization that meets three conditions. It is on the Claude API, it is set to **Customer use** in the Verification Portal, and it doesn't have HIPAA readiness. Usually that is the organization that serves end customers, so the developer checks that one first. An organization failing any condition doesn't qualify, and a vendor that has no qualifying organization asks its account team.